Two identifiers appear in each rate-limit entry that the Claude API returns from the beta endpoint `GET /v1/organizations/rate_limits`, and they name different things. One belongs to the rate-limit group (a model family or an API-surface category) and sits inside the group object as `group.id`. The other belongs to the entry, holds steady within the organization and changes from one organization to the next. That second identifier is the entry's top-level `id`.